**Padded or resized size: which do I divide Claude's coordinates by?**

*I heard Claude pads images. To normalize boxes, I use the padded size since that's what it perceives, right?*

Use the resized dimensions. Claude does pad every image, whether or not it was resized, extending the bottom and right edges to the next multiple of 28 pixels. A page resized to 924×1307 turns into 924×1316, for example. That added area is empty: Claude perceives it, but your content fills only the unpadded region. Dividing by 1316 in place of 1307 would scale your values by a small amount and throw them off. Whenever you normalize or rescale coordinates from the Claude API, base the math on the size before padding, here 924×1307.